**Our admin pinned Opus without the 1M suffix. Can I still get the bigger window in Claude Code?**

*I can't edit the deployment's environment variables, but I've got a long session coming up.*

Yes. Run this in your Claude Code session:

```
/model opus[1m]
```

Claude Code takes the model named in `ANTHROPIC_DEFAULT_OPUS_MODEL`, the variable that decides what the `opus` alias points to, and applies the `[1m]` suffix to it. That suffix selects the 1 million token context window, and the variable itself stays as your admin set it. For a pinned Sonnet model, `/model sonnet[1m]` works the same way.

Use the suffix only when the underlying model supports 1M context. Opus 4.6 and Sonnet 4.6 are models that default to 200K and reach 1M through it.